# Organization administration in the Anthropic TypeScript SDK, September 2026

Over one month, the Anthropic TypeScript SDK's coverage of organization management grew in four areas.

## The Admin API

The largest step came on 2026-09-30. Version 0.130.0 declared the Organization API endpoints generally available (GA). It extended the Admin API with Claude Enterprise analytics, spend limits, and RBAC (role-based access control) groups and roles. It also added per-user usage and cost reports, Plugins and Plugin Marketplaces, and a way to remove a plugin's org-wide installation setting. Version 0.131.0, released the same day, contributed an endpoint for listing spend limits.

## Usage reports

Earlier in the month, on 2026-09-04, version 0.124.0 gave usage reports a Claude Tag category and user breakdowns. That release also allowed a workspace ID to be sent on more endpoints.

## Rate limits

Rate limits changed twice. Version 0.127.0 (2026-09-18) introduced `group`, which carries a `display_name`, and marked `group_type` as deprecated. Ten days later, version 0.129.0 (2026-09-28) added `include_inherited` and `source` to workspace rate limits.

## User profiles

User profiles were revised across three releases. In the beta of version 0.123.0 (2026-09-01), `access_type` took over from the removed `relationship`, and `external_user_onboarded_at` appeared. Version 0.125.0 (2026-09-10) followed with the beta value `user-profiles-2026-09-04` and the `external_user_details` addition. Version 0.126.0 (2026-09-15) let the user profiles methods accept a `workspace_id` parameter.

Two of these changes affect existing code differently: `relationship` was removed outright, whereas `group_type` was deprecated.